Marta, a plant pathologist, has picked up AI tips from labmates and scattered videos, but she wants something organized that she can finish between greenhouse rounds. She also wonders whether she will have a credential to show her department afterward.

Claude Academy's AI Fluency for Scientists, currently in beta, fits the first wish. It is a structured program that teaches an AI-fluent way of approaching your work. The course has 40 lessons and takes about 3 hours in total, so Marta could spread it over a few afternoons. It does not meet the second wish, because the course awards no completion badge. What she takes away is the method itself, along with things she builds in Claude during the exercises, such as a workspace where Claude already knows her research.